# How to prepare your shell before deploying Claude apps gateway on AWS

The AWS example deployment of Claude apps gateway, the private HTTPS endpoint between Claude Code and Amazon Bedrock, is provisioned with commands that read four shell variables. Treat the example as a starting point to adapt, since it is not a supported production deployment.

**1. Check your tools.** You need an AWS account with permission to create the example's resources, the AWS CLI v2 installed and authenticated, and Docker installed locally.

**2. Confirm the network.** The VPC must have at least two private subnets in different Availability Zones (AZs), since the internal load balancer needs subnets in two AZs. It also needs outbound internet access through a NAT gateway, because the gateway has to reach Bedrock and your identity provider.

**3. Look up the IDs.** If you don't know the VPC ID, run `aws ec2 describe-vpcs`. Then list that VPC's subnets and choose two private ones whose `AZ` values differ:

```bash
aws ec2 describe-subnets --filters "Name=vpc-id,Values=<your-vpc-id>" \
  --query 'Subnets[].{ID:SubnetId,AZ:AvailabilityZone,CIDR:CidrBlock}' --output table
```

**4. Export all four values** before running any deployment command:

```bash
export AWS_REGION=us-east-1
export ACCOUNT_ID="$(aws sts get-caller-identity --query Account --output text)"
export VPC_ID=<your-vpc-id>
export PRIVATE_SUBNETS="<subnet-id-a> <subnet-id-b>"
```

For `AWS_REGION`, `us-east-1` is only an example of a US region; choose one where Bedrock serves the Claude models you need. `PRIVATE_SUBNETS` holds both subnet IDs in one quoted string, separated by a space.